HIPAA eligibility is absent from every sub-feature of one Claude Platform product, with no carve-out for any of them. That includes vaults, where per-user credentials for third-party services are registered so that sessions can authenticate. The product in question is Claude Managed Agents, which is in beta and uses the `managed-agents-2026-04-01` beta header.